An analytics engineer at a logistics company has an agent answering business questions, and she wonders whether a second pass that argues with each answer is worth the slower replies. Anthropic's Data Science and Data Engineering team tested this idea and reported the result in the June 3, 2026 article "How Anthropic enables self-service data analytics with Claude." The team calls the technique adversarial review: a Claude skill aggressively challenges all the underlying assumptions behind a potential final answer. Within the team's eval set, it increased accuracy by 6%. The cost was 32% more tokens and 72% higher latency. Those figures come from Anthropic's own eval set, so the engineer has a reference point for the trade-off, and she still has to decide how much spending and waiting her users will accept.